After an afternoon auditing session IDs, the developer of a guitar practice coach on `claude-sonnet-5-6` has found nothing wrong, yet the Claude API keeps saying a thinking block is "bound to a different conversation".

Session IDs were the wrong place to look. The error comes from the prefix check in preserved thinking, and that check compares neither sessions nor users. It examines the content that precedes a thinking block, so "a different conversation" means different earlier content.

A block can fail in two ways. Something ahead of it changed after Claude produced it, or a thinking block that sat between others was left out or moved. For the guitar coach, the useful questions are whether the code rewrote anything earlier in the request, such as `system`, `tools` or a previous message, and whether it skipped or reordered a thinking block when rebuilding the history.